Deploying on AWS leaves a gap for teams with Mythos access. Claude Platform on AWS does not carry Claude Mythos 5.1 (`claude-mythos-5-1`), and it is missing from the documented platforms for the newer release too. The two places known to serve that newer release, Claude Mythos 5.2 (`claude-mythos-5-2`), are Claude Models on Google Cloud (Anthropic managed) and the Claude API. Support anywhere else has to be confirmed on the model's docs page.